A sales manager reviewing her team's leads is tired of seeing people described as "hot" or "warm" with no number behind the word. She asks Claude how one lead scores.

With the Common Room plugin, the contact-research skill tells Claude to report the `leadScores` property as the raw score or percentile, never as a label. To get there, the skill fetches contact details in two calls. Claude first calls `commonroom_get_catalog` to see which Contact properties her workspace has. It then calls `commonroom_list_objects` with only the `properties` that the question needs, rather than every field. For a question about the score, that means requesting `leadScores`, and she receives the figure itself.